`addMessage(response)` and `addUserMessageOfContentBlockParams(toolResults)` are the two calls that extend the conversation on each pass of a manual tool loop in the Anthropic Java SDK. Both are on the beta `MessageCreateParams.Builder`. The first appends Claude's `BetaMessage` unchanged, thinking blocks included. The second appends one user message built from a `List<BetaContentBlockParam>` that has one `tool_result` block (a tool's output) for each `tool_use` block (a tool call).

```java
createParamsBuilder
    .addMessage(response)
    .addUserMessageOfContentBlockParams(toolResults);
```